Lena's personal Claude Code mod searches her whole project folder, and at her organization, which is under HIPAA, the search fails entirely. Her administrator denied reading only one subfolder, so she expected partial results.

The `hipaa-default` mod does not filter. A `Grep` or `Glob` over a folder that a `Read` deny rule reaches under is refused whole, as unread, meaning the call is treated as one that could not be matched against the deny rules. Searching a folder that no such rule reaches under avoids this refusal.

Uploads are held as well. A mod's `file_upload` to Claude in Chrome, alone or inside a `browser_batch`, or to the Desktop Browser pane, is refused where such a rule covers a path. It is refused as unread where such a rule exists and a path cannot be judged.